**Our director keeps asking whether staff are really using Claude or just signed in once. Which numbers should I be watching?**

For the Acceleration phase of a Claude for nonprofits rollout, the scaling and integration stage, there are three leading indicators to monitor. The first is the percentage of weekly active users. The second is the percentage of users with 10+ chats. The third is the project adoption percentage. Usage analytics can be viewed on Team and Enterprise plans, and the recommended approach is to track activity metrics in the usage analytics dashboard and with surveys as well.